**Which description extracts better**

Given two descriptions of the same variable, "ICD-10-CM code for primary dx" and "Primary diagnosis as the clinician stated it", Anthropic's guidance says the second one extracts better. The first is phrased in schema terms, and the second in the terms of the clinical note. That pair illustrates the advice for the `desc` key in clinical-note-extract, a skill in anthropics/healthcare: describe each variable in the note's language. Another description from the skill's example schema reads:

```json
"desc": "is the patient on home O2"
```